**Q: Claude for M365 reads my Excel sheet in a bunch of separate passes instead of all at once. Bug?**

That is expected behavior. One Claude for M365 read in Excel returns up to 2,000 cells with data, so Claude reads a large sheet in several steps. Claude sends each of those steps to Office and waits for Office to finish it. If the task involves only part of the sheet, name the sheet and range in your request so that Claude has only what the task needs. This per-read limit is separate from Office's own limit of 5,000,000 cells read from one range.